The `tres-asset-balance-validation` skill in the TRES Finance plugin for Claude Code starts its DeFi position lookup on the DeBank side. It first fetches DeBank's `all_complex_protocol_list` for each wallet to discover which protocols have positions. It then maps the DeBank protocol names to TRES application names, which are lowercase and hyphenated, for example "aave-v3". Those names fill the `application` filter of the TRES query `getStatelessWalletsPositions`.